**Criteria, not bare labels, for sorting student work**

A bare label does not say what a student response has to contain, so math plans are required to spell out criteria for each of three groups of exit-ticket work and to print all three in full. The criteria go into a `cards` block in the lesson plan, following the point where the exit ticket is pulled in. In the `k12-lesson-plan-creation` skill from Anthropic's k12-teacher-skills repository, these groups are the sort buckets *Got it*, *Almost there* and *Needs re-teaching*.